An engineer on a warehouse-operations agent tracks what share of each prompt is reused from earlier requests, and wants to know when reconfiguring the agent hurts that number least. On the Claude API, that share is cache reads as a fraction of prompt tokens, computed from the `usage` fields.

Anthropic's triage-agent test on Claude Sonnet 5 with the 5-minute cache gives reference points. The changes were an effort switch and one added tool, timed against compaction, which summarizes a long history. Cache reads were 91% of prompt tokens with no changes, and also 91% when the changes came on the first request after compaction. They dropped to 85% with mid-session changes and 86% with changes on the request that triggered compaction. The engineer should reconfigure on the request following the compaction, since the triggering request is one step too early.